**Preserving what agents write to memory when Terraform manages the document**

An agent may update a memory document in the middle of a session, and that work can be lost if a Terraform configuration controls the same document's content. With the Anthropic Terraform provider, decide which documents belong to agents. For each of those, tell Terraform to disregard differences in `content` by adding this lifecycle setting to the document's `anthropic_beta_memory` resource:

```hcl
lifecycle { ignore_changes = [content] }
```